A web developer at a health insurer has just had his team's Slack channel cleared by compliance as free of protected health information. Claude is off across the workspace by default, so it says nothing useful there yet, and he wants to know what to ask his administrator to do.

On the Enterprise plan, Claude Tag, the Claude app that works in Slack channels, can be turned on for an individual channel. An Owner of the Claude organization or a Claude Tag admin goes to `claude.ai/admin-settings/claude-tag`, opens the **Channels** tab under **Claude's access**, opens the approved channel's page, and turns on the **Enable Claude Tag in this channel** switch.

If his team's channel doesn't appear on the **Channels** tab, it has to be set up first, and then the switch can be turned on.